# Checklist: Validate a Bearer Credential Before Sending It to Claude Tag

An add request in the Claude Tag API (beta, limited to Claude Enterprise organizations) succeeds or fails as a whole: when the API refuses one field, nothing is stored. A form or script that creates `bearer` credentials for a Bundle can run these checks first. A `bearer` credential adds HTTP headers to Claude's request and overwrites any that share a name.

**Top-level fields**

- [ ] `display_name` is a string that fits on one line, isn't blank, and doesn't include `sk-ant-`.
- [ ] `allowed_hosts` is present as a list of strings naming the hosts that get the credential.
- [ ] `path_prefixes` is either a list of strings or deliberately left out. Leaving it out means that every path gets the credential.
- [ ] `auth` is an object whose `type` is `bearer` and whose `headers` field is a list.

**Each header entry**

- [ ] Both `name` and `value` are filled in.
- [ ] `value` holds the entire header value with its scheme, for example `Bearer YOUR_TOKEN`.
- [ ] `value` has no leading or trailing space, which is easy to pick up when pasting a token.

**The set of names**

- [ ] No name appears twice. The API ignores case, so `authorization` and `Authorization` are duplicates.
- [ ] No name is one of the headers that a credential can't set.

This Python helper covers the last group:

```python
BLOCKED = {"connection", "content-length", "host", "keep-alive",
           "te", "trailer", "transfer-encoding", "upgrade"}

def names_ok(headers):
    names = [h["name"].lower() for h in headers]
    if len(names) != len(set(names)):
        return False
    return not any(n in BLOCKED or n.startswith("proxy-") for n in names)
```